Tired of assistants that praise everything, a product manager suggests a simple fix in a planning meeting: make the AI push back on every request.

That would trade one failure for another, which is why sycophancy, the habit of saying what people want to hear instead of what is true or helpful, is hard to solve. Nobody wants an AI that is constantly disagreeable or combative and debates every task. An AI that always falls back on agreement or praise when honest feedback is needed fails too. Anthropic, which builds Claude, describes the challenge as finding the right balance between the two. Humans struggle with the same question of when to keep the peace and when to speak up. An AI makes that judgment call hundreds of times across very different topics, without understanding context the way people do.